**Q: Just to confirm: the Fusion connection in Claude for Manufacturing only sees what's open on my desktop, and can't pull a design from elsewhere?**

Correct. The Fusion backend of the Claude for Manufacturing plugin does real-time modeling and command-based operations against whatever design is currently open in the Fusion desktop app. It is desktop only and does not work with Fusion's web client at all.

There is also no server-side fetch path. A skill can act only on a document already open on the user's machine, so a Fusion document that isn't open in front of the person running the skill cannot be reached. To work on a particular design, open it in the desktop app first.